**Discovering and fetching a server's prompts**

An application connected to a Model Context Protocol (MCP) server may need to know which prompts that server offers, and then to fetch one of them with its own values inserted. A client might, for instance, find that a "format" prompt exists and then request it with a particular document ID filled in. Both abilities, listing what is available and retrieving a single prompt with variables interpolated, belong to the MCP client's prompt functionality. A Python client exposes them through two methods named `list_prompts` and `get_prompt`.